Alice's tokens are already saved in a vault, and an agent now needs them to build her Slack digest. In Claude Managed Agents (beta), the application does not resend the tokens. It names her vault by ID while creating the session, as this Python call shows:

```python
session = client.beta.sessions.create(
    agent=agent.id,
    environment_id=environment.id,
    vault_ids=[vault.id],
    title="Alice's Slack digest",
)
```

The vault reference is set per session, and the parameter that holds it is the `vault_ids` list.